The office manager at a film post-production studio asks a developer for a tool that will "just give editors whatever they asked for" when they want more Claude usage. The developer cannot find that number anywhere in the data.

It does not exist. In a Claude Enterprise organization, a member who clicks **Request more usage** in claude.ai creates a spend limit increase request, and that request carries no requested amount. The Spend Limits API, available to Claude Enterprise only, leaves the figure to the admin.

The tool therefore needs its own input field or rule for the new limit. It sends the chosen value as `amount` to `POST /v1/organizations/spend_limit_increase_requests/{id}/approve`, authenticated with an Enterprise Admin API key that holds `write:spend_limits`. The value is a string in minor units of the billing currency, so `"75000"` sets the editor's limit to $750.00 in a USD organization.